When only one review case is of interest and its ID is known, the beta Compliance API on the Claude platform lets a caller read it directly. The ID is placed after `/v1/compliance/review/cases/` as the `case_id` path segment of a GET request. This operation is named Get Review Case.

```
GET /v1/compliance/review/cases/{case_id}
```